**Q: Our Claude Code policy helper calls a slow service. How long does it get, and what happens if it runs over?**

By default it gets 10 seconds. The policy helper is the executable that computes managed settings, and `policyHelper.timeoutMs` controls how long Claude Code waits for it before counting the run as failed. The value is an integer in milliseconds, with a default of `10000` and a minimum of `1000`:

```json
{
  "policyHelper": {
    "path": "/usr/local/bin/claude-policy",
    "timeoutMs": 5000
  }
}
```

Running over is handled exactly like a non-zero exit. At startup, that means Claude Code refuses to start. If the service may be slow or down, have the helper serve from its own cache and exit `0`.